A plugin skill in Claude Cowork, such as `/write-query` from the Data plugin, is a starting point and can be changed. You can customize it with your own practices and expertise, or save the work done in a task as a skill of your own. One prompt covers either route:

```
Make what we've done in this task so far into a skill, or edit the /write-query skill with my feedback.
```

After a few minutes of conversation, the skill runs with your standards from then on.